A knitting-pattern helper in Python looks up yarn weights with tools, then writes long row-by-row instructions. Its author wants more output room in later turns but hesitates, afraid that adjusting anything mid-loop means managing the whole transcript by hand.

In the Python tool runner (beta) of the Claude SDK, the two state methods have different consequences. `set_messages_params()` changes request parameters without taking over message history, and the runner still appends the assistant message and tool result automatically:

```python
for message in runner:
    runner.set_messages_params(lambda params: {**params, "max_tokens": 2048})
```

`append_messages()` is the one that signals you're managing history yourself. Calling it suppresses the automatic append for that iteration, so the assistant message and tool result must be part of what you append if the turn should count. The TypeScript runner differs: there, `setMessagesParams()` also marks state as managed by you.